**Why Claude.ai sign-in still appears after choosing `3p` in Claude Desktop Setup**

Some devices may keep offering Claude.ai sign-in even though their profile was made with the deployment mode `3p`. This happens when the profile came from Setup in Claude Desktop v4.16336.0 (2026-11-03) and the device runs an earlier version. Setup in that release exposed `deploymentMode` alone, which earlier versions do not read. For as long as some devices remain on older versions, the profile needs the older key too: `disableDeploymentModeChooser`, with the value `true`.